# PDF Tools: A Local PDF Workstation for Claude Desktop

PDF Tools is a package listed in the Claude marketplace that turns Claude Desktop into a PDF workstation built on local file operations. A user opens a PDF that is already on the computer and can then read and search it in an interactive viewer, fill and sign forms, extract text and data, and merge, split or compare documents.

## Where it runs

The package works through MCP, the interface by which a host application calls its tools and receives their results. It targets Claude Desktop and other local MCP hosts today. Its listing states that it does not yet include a remote Claude/Cowork connector.

## Where the data goes

File handling and content processing follow different rules. Reading, rendering, editing and saving all happen on the user's machine, and PDF Tools does not upload files to a separate PDF service. Content that comes back through MCP is another matter: text, images or metadata returned that way may be processed under the data terms of the selected host or model provider. In Claude Desktop, the user chooses which folders PDF Tools may read from or write to.

## Documents and intended users

According to the listing, PDF Tools works with forms, contracts, research papers, technical manuals, invoices, financial statements, scanned documents, municipal packets and encrypted PDFs. The listing describes the package as best for people who need more than a viewer and names four groups in particular: operators processing forms, lawyers organizing contracts, accountants handling tax documents and researchers reviewing papers. It also includes anyone who wants local PDF file operations with their chosen MCP host.